**How should I handle DNS and the certificate for Claude apps gateway on AWS? It's internal, so I'm not sure what's typical.**

The AWS example deployment of Claude apps gateway expects a TLS hostname to be ready before you start. The typical choice is an internal DNS name in a Route 53 private hosted zone, with the name pointing at the internal Application Load Balancer that fronts the gateway. That name needs a matching ACM certificate, and there are two ways to get one: import a certificate into ACM, or have one issued by AWS Private CA. Claude Code clients connect to the load balancer over HTTPS, so both the name and its certificate are among the prerequisites for the deployment.